A crossword clue generator has run happily on Claude Sonnet 5.5 with reasoning skipped. To compare clue quality, its developer reruns the same request body against a different Claude model, changing only the model name. The experiment ends at the first call with a 400 `invalid_request_error`:

```text
"thinking.type.between_tools" is not supported for this model.
```

The request still carries `"thinking": {"type": "between_tools"}`, and Claude Sonnet 5.5 is the one model that accepts this value. The fix is to send a thinking type that the new model accepts. For Claude Opus 5 or Claude Haiku 5.5, thinking is turned off with `{"type": "disabled"}` at `high` effort or lower. On Claude Sonnet 5.6 the message continues with advice to use adaptive thinking and low effort, because that model always thinks.